Choosing among Anthropic's tools depends on the kind of job. For conversational drafting, the match is chat. Coding goes to Claude Code, and knowledge work that spans several apps goes to Claude Cowork, the agent that runs in the Claude desktop app. Anthropic lays out this three-way pairing as a product matrix in "The Claude Cowork product guide," dated June 5, 2026.